Starting a fresh Slack thread isn't necessary for Claude to pick up a new host rule in Claude Tag. A thread that has been running gets the change on the same schedule as one opened later, within about a minute. The same holds for a rule that takes access away, which can affect a task midway. This is how changes to a Bundle's domain entries propagate in the Claude Tag API, a beta for Claude Enterprise organizations only.